Zero data retention and HIPAA readiness each have an eligibility status per Claude Platform feature. For thinking between tool calls on `/v1/messages`, both statuses are Eligible, and the zero data retention status carries restrictions for Covered Models. Model support is a separate question: select models offer the capability, most as Available and Claude Haiku 4.5 and Claude Opus 4.5 as Beta. The feature with this profile is interleaved thinking.